# Migration note: moving vault creation from AWS to Google Cloud

A script creates vaults, the objects that store credentials for agents in the Managed Agents beta, on Claude Platform on AWS. It needs to run against Google Cloud (Anthropic managed) as well. The AWS call is:

```bash
curl https://aws-external-anthropic.$AWS_REGION.api.aws/v1/vaults \
    -H 'Content-Type: application/json' \
    -H 'anthropic-version: 2026-10-21' \
    -H 'anthropic-beta: managed-agents-2026-04-01' \
    --aws-sigv4 "aws:amz:$AWS_REGION:aws-external-anthropic" \
    --user "$AWS_ACCESS_KEY_ID:$AWS_SECRET_ACCESS_KEY" \
    -H "x-amz-security-token: $AWS_SESSION_TOKEN" \
    -H "anthropic-workspace-id: $ANTHROPIC_AWS_WORKSPACE_ID" \
    -d '{"display_name": "Example vault"}'
```

**What stays.** Three headers carry over unchanged: `Content-Type: application/json`, `anthropic-version: 2026-10-21` and `anthropic-beta: managed-agents-2026-04-01`. The JSON body carries over too.

**What goes.** The AWS signing pieces are not part of the Google Cloud request. These are the `--aws-sigv4` option, the `--user` option with the access key ID and secret access key, and the `x-amz-security-token` header with the session token.

**What replaces them.** Google Cloud takes a bearer token in the `Authorization` header, printed by `gcloud auth application-default print-access-token`.

**What moves.** On AWS the workspace ID is sent in the `anthropic-workspace-id` header. On Google Cloud it sits in the URL path after `workspaces/`, following the project ID and the location `global`.

The resulting Google Cloud call:

```bash
curl https://claude.googleapis.com/v1/projects/$ANTHROPIC_GOOGLE_CLOUD_PROJECT/locations/global/workspaces/$ANTHROPIC_GOOGLE_CLOUD_WORKSPACE_ID/invoke/v1/vaults \
    -H 'Content-Type: application/json' \
    -H 'anthropic-version: 2026-10-21' \
    -H 'anthropic-beta: managed-agents-2026-04-01' \
    -H "Authorization: Bearer $(gcloud auth application-default print-access-token)" \
    -d '{"display_name": "Example vault"}'
```